**Q: I figured the regulatory-legal plugin verifies its citations out of the box, so hooking up a research tool is unnecessary. Am I wrong?**

You are. The cold-start-interview skill of claude-for-legal's regulatory-legal plugin instructs Claude to tell users to connect a research tool before their first digest or gap check. Without such a tool, every citation gets flagged as unverified. With one, citations are verified against a current database. How you connect depends on where you work. In Cowork, go to Settings → Connectors. In Claude Code, authorize the tool when a skill prompts you.